**Confirming that a proxy certificate is blocking voice dictation in Claude Code for VS Code**

Voice dictation in the Claude Code VS Code extension can fail behind a proxy that inspects TLS traffic, until Claude Code trusts that proxy's certificate. The log gives the evidence. Open it from the Command Palette with **Claude Code: Show Logs** and read the most recent `WebSocket error` line. A certificate error there, for example `unable to get local issuer certificate`, confirms the cause. The message you see when dictation fails is `Dictation error: Couldn’t connect to the speech service`, or `Dictation error: WebSocket error:` on earlier versions.